Piano students put their phones down to practice scales and return whenever they like. The Ruby developer of their coaching app, which uses `claude-haiku-5-5`, has sketched rescue code for follow-up requests that the API won't attach to the stored conversation.

That sketch duplicates the SDK thread helper. With message threads (beta, header `message-threads-2026-08-12`), the server holds a conversation briefly, a create request starts it, and a continue request adds new messages. When a continue request comes back with one of three error codes, the helper recovers without help:

- `thread_not_found`
- `thread_already_continued`
- `thread_continue_in_flight`

Its recovery is a replay: the full conversation goes out once in a new create request. The list stops at those three codes. A `thread_fingerprint_mismatch` error is passed to the Ruby code, and so is `thread_unsupported_request` unless the helper was configured otherwise.